**SEP-1613: JSON Schema 2020-12 as MCP's default dialect**

SEP-1613 is a Standards Track proposal for the Model Context Protocol (MCP), written by Ola Hungerford and created on 2025-10-06. It establishes JSON Schema 2020-12 as the default dialect, meaning the assumed JSON Schema version, for schemas embedded in MCP messages. The proposal has reached Final status and is preserved as a historical record of the design as accepted. Protocol changes made after finalization do not appear in it, so the current MCP specification and its changelog are the authority on present requirements.